**Worked example: asking to set up Mailopoly**

Consider a user who keeps mail in a Yahoo account and an Outlook account and wants an AI assistant to work with both. Mailopoly, a plugin in the Claude marketplace on claude.com, is listed for this situation. Its listing states that it connects all of a user's accounts at once (Gmail, Outlook, Yahoo, iCloud and any IMAP mailbox) and gives the assistant every one of them through a single connection. Both of this user's providers are among those named.

The plugin includes two components:

- **Mailopoly** is the connection itself. It connects to `fastapi.prod.aws.mailopoly.com`.
- **connect-mailopoly** handles signing in. Its description begins, "Sign in to Mailopoly so its email tools work."

Suppose the user writes, "Set up Mailopoly for me." The description of `connect-mailopoly` says to use it when the user asks to connect, sign in to, log in to or set up Mailopoly, so this request matches the last of those four phrasings. "Log in to Mailopoly" or "Connect Mailopoly" would match in the same way.

The example shows how the two components divide the work. One names where the plugin connects, which is `fastapi.prod.aws.mailopoly.com`. The other signs the user in, and the stated purpose of that sign-in is to make Mailopoly's email tools work. By the listing's account, the single connection would give the assistant both the Yahoo account and the Outlook account.